**Who decides when an MCP request becomes a task**

The choice to answer with a task handle belongs to the server in revision 2026-07-28 of the Model Context Protocol (MCP) specification. One condition applies on the client side: the request's capabilities have to declare the tasks extension. Tasks are not found in the core protocol of this revision, because SEP-2663 relocated the experimental feature to an official extension. Its identifier is `io.modelcontextprotocol/tasks`.